"Optimizing for cost and intelligence", Anthropic's platform guide, is one of two mandatory fetches in `/claude-api cost-optimize`, the workflow for reducing Claude API spend. The other is the Pricing page. Both are retrieved before any savings are sized. Two further references are optional at that stage: the cookbook "Cost optimization on the Claude API" and the Usage and Cost Analytics API docs, which are fetched when the user needs the full write-ups or the schemas.